When a Claude Enterprise member's spend-limit increase request is approved automatically, an automatic raise is placed on that member's per-user limit. The raise has an `expires_at` time, and Anthropic reverts the limit at some point after it. No other kind of spend limit can carry such a raise. List Spend Limits, the Claude API's beta endpoint `GET /v1/organizations/spend_limits`, reports the raise in the read-only `auto_raise` field, which is `null` on a limit without one.